`cost-optimize`, the cost optimization workflow, and Batch Processing are the fit for a Claude API workload whose results nobody is waiting for. Latency optimization aims to cut the time per completed task, which makes it the wrong workflow in that situation. Such a workload should be pointed to those two options in place of latency levers.